**Klue in the Claude Marketplace**

Klue is a connector in the Claude marketplace, listed with the summary "Access competitive intelligence, win-loss, & deal support." The listing offers an "Add to Claude" link and says that connecting Klue to Claude gives instant, cited answers based on trusted competitive intelligence and win-loss data.

The listing describes the connection as Klue's MCP (Model Context Protocol) and names two groups of users. The first group is sellers, who according to the listing get real-time, cited answers on three subjects: positioning, objections, and what to do next in the specific deals that they have in flight. The second group is PMMs, or product marketing managers. For them the listing names three activities: analyzing win-loss patterns and competitive signals, researching voice of buyer, and updating content in Klue directly via Claude. That last activity means the connector is presented as a way to change Klue content as well as to read it.

Most of the connector's tools fall into families for cards, battlecards, win-loss material and deals. Three tools sit outside those families:

- `klue-answers_match-smart-answers`, the only tool with the `klue-answers` prefix
- `klue-content_search_klue_content`
- `klue-content_report_data_gap`

The last two share the `klue-content` prefix with the win-loss transcript and report tools, although neither has "win_loss" in its name.